**New to Claude here! I've been playing with Apple Foundation Models in Swift. Is there a Claude library for that, and do I have to put a key in my app?**

The library is the Claude for Foundation Models Swift package, the Claude Platform library for Apple Foundation Models. It is in beta, so it requires the OS 27 betas and its APIs might change.

Your shipped app doesn't need a key, because the package supports App Attest as an authentication method. Each installation of an iOS or macOS app proves through Apple's App Attest service that it is a genuine build, then receives a short-lived token billed to your workspace. Requests must go to `api.anthropic.com`. The Simulator and hardware without a Secure Enclave cannot perform App Attest, so use an API key while developing in the Simulator.